`isRequiresAction()` on an idle event's stop reason tells an Anthropic Java SDK client that a Claude Managed Agents session has gone idle because it is waiting on the client, for instance for a tool confirmation. The stop reason in that case is `requires_action`, the work is unfinished, and the loop over the beta event stream must go on. Any other stop reason on an idle event is the cue to leave the loop.

```java
if (event.isSessionStatusIdle()) {
    if (!event.asSessionStatusIdle().stopReason().isRequiresAction()) break;
}
```